**New to this, so forgive the basic question. If software assigns our support tickets, how would the agents know whether its choices make sense or need fixing?**

Claude can give a short explanation with each classification, so an agent sees a reason next to the category. Many traditional machine learning models offer little insight into how they reach a decision, which is why needing explanations is a key indicator for choosing Claude. The explanations serve your team in two ways: they help people trust the automated routing, and they help people adjust it when that becomes necessary.